A `pause_turn` response from the Claude API's advisor tool (beta) is resumed by appending the assistant message to `messages` with its content unchanged, including the `server_tool_use` block. Send the request again with the same advisor tool and the same `advisor-tool-2026-03-01` beta header. Neither a user message nor a `tool_result` block needs to be added. The API runs the pending advisor call and continues the executor model's turn in the new response. Should the resumed turn pause again, repeat the step.